**When hooks run in Claude Code**

Hooks run a script, HTTP request, MCP tool call, prompt, or subagent when Claude Code reaches a lifecycle event. They work on trigger, firing on their event without Claude deciding. The lifecycle events include tool execution, session boundaries, prompt submission, permission requests, and compaction. These five are examples rather than the full list of events.